**How to set up a Cowork project and run its first session**

A Cowork project groups folders, instructions and context for work that you return to often. Follow these steps to create one.

1. Open **Projects** in the left navigation and choose the **+** button.
2. Pick a starting point. **Start from scratch** makes an empty project with a new folder. **Import a project** brings an existing claude.ai project into Cowork. **Use an existing folder** points at a folder you already work from.
3. Enter a name and a short description so you can tell the project apart in the sidebar.
4. Attach the local folders Claude should have access to, and write the standing instructions you want applied to every session.
5. Select the project in the sidebar. A new Cowork session opens with those folders mounted and those instructions applied. Claude's new files go into the project's folders, and what it learns goes into the project's memory for later sessions.

More folders, links or projects from Chat can be attached at any time from the project's settings.

**If an imported project shares a name with one of yours.** You can choose **Merge into existing**. The imported project's sessions move into your project, and its description, if it came with one, is placed below yours. A ready-made project from your organization keeps its own description.

**If projects you didn't create appear in your list.** An organization that deploys Claude Desktop with its own model provider can add ready-made projects. Your copy is yours to change, archive or delete, but a deleted copy doesn't come back. Later changes from the organization reach your copy only while its name, description and instructions are ones you haven't changed.